**`stop_reason` and `refusal_category` in Claude Code traces**

`stop_reason` on the `claude_code.llm_request` span copies the API response's `stop_reason`, with values such as `end_turn`, `tool_use`, `max_tokens`, `stop_sequence`, `pause_turn`, or `refusal`. Claude Code's beta tracing repeats the value, wrapped in a string array, as `gen_ai.response.finish_reasons`, following the OpenTelemetry GenAI semantic convention. On Claude Code v2.1.341 or later, `refusal_category` gives the category of a refused request when one is available.